**`next.origin` in a Claude Code `settings.read` hook**

`next.origin` identifies who is reading settings when a Claude Code mod's `settings.read` hook runs; `next` is the hook's third argument, the next handler in the chain. If Claude Code is the reader, the value is `{ plugin: 'engine', tier: 'core' }`. If a mod is the reader, `plugin` holds that calling mod's name. The hook runs for Claude Code's own reads only on v2.1.304 or later.

```javascript
on('settings.read', async ($, e, next) => {
  $.ui.log('Settings read by ' + next.origin.plugin)
  return next(e)
})
```